**Register, validate, attach: the order for customer-managed keys**

Registering an encryption key with an Anthropic organization is only the first of three moves in customer-managed encryption key (CMEK) setup. Registration supplies a display name, a geo and a provider config, and yields a key ID. That ID is then validated and finally set on the workspace. On Claude Platform on AWS the middle move does not exist and the client is different. Elsewhere, the Claude Admin API in the Python SDK (August 26, 2026 releases and later) does the work with `external_keys` and `workspaces.update()`:

```python
key = client.beta.organization.external_keys.create(
    display_name="prod-key",
    geo="us",
    provider_config={"type": "aws", "kms_arn": "arn:aws:kms:..."},
)
client.beta.organization.external_keys.validate(key.id)
client.beta.organization.workspaces.update("wrkspc_...", external_key_id=key.id)
```